**Q: My MCP Inspector load run blew past both its error-rate limit and its p99 limit, but the error code only mentions one. Did it skip the other check? And do I still get the stats when it fails?**

Both checks ran. When several thresholds are breached, the message lists all of them, while `code` names only the first in a fixed order: error rate, p50, p95, p99, throughput. Breaching `--load-max-error-rate` and `--load-max-p99` together therefore yields `load_error_rate_exceeded`, and the p99 breach appears in the message.

You still get the stats. The full summary prints first whether or not a threshold is breached, and a breach then exits `10` with an error envelope on stderr.